Before announcing to staff that Claude is ready, a university IT administrator named Helen wants a quick terminal check against the school's Microsoft Foundry resource. She would rather paste one command than write a program.

A curl call to the Claude Messages API does the job. It needs the Foundry resource in the hostname, the API version as a header, the key in an `api-key` header and a JSON body that names the model:

```bash
curl https://$ANTHROPIC_FOUNDRY_RESOURCE.services.ai.azure.com/anthropic/v1/messages \
    -H 'Content-Type: application/json' \
    -H 'anthropic-version: 2026-10-21' \
    -H "api-key: $ANTHROPIC_FOUNDRY_API_KEY" \
    --max-time 600 \
    -d '{"max_tokens": 1024, "messages": [{"content": "Hello, world", "role": "user"}], "model": "claude-opus-5-5"}'
```

Helen sets `ANTHROPIC_FOUNDRY_RESOURCE` and `ANTHROPIC_FOUNDRY_API_KEY` first. In the body, `max_tokens` is the maximum number of tokens to generate before stopping, and `messages` holds her single `user` turn.